Ravi builds a homework-help service in which Claude asks a second model for guidance on hard problems. The guidance runs long, so he plans to limit each consultation to 500 tokens of visible text.

The control he wants is `max_tokens` on the advisor tool (`advisor_20260301`) in the beta Messages API, but two details change his plan. The minimum is 1024, so 500 is too low. The cap also bounds the advisor's total output per call, thinking plus text, and not the text alone. `MODEL_ID` below stands in for a real model ID.

```json
{"type": "advisor_20260301", "name": "advisor", "model": "MODEL_ID", "max_tokens": 2048}
```

This optional field sits inside the tool definition and is distinct from the request's top-level `max_tokens`. If Ravi omits it, the advisor model's default output cap applies.